Forty thousand online lookups went out last month from a wine shop's pairing assistant. Some came back with one hit, some with many, and 500 failed outright. The owner assumes the long result lists raised the lookup fee and that the failures were wasted money.

Neither assumption matches how the web search tool is billed on the Claude API. The fee is $10 USD per 1,000 searches, and every search counts as a single use no matter how many results it returns. A search that ends in an error is not billed. The shop therefore pays for 39,500 searches, which is $395. That fee is separate from tokens: the content that the searches generate is also charged at standard token costs, so longer results show up in the token part of the bill.